Lucía maintains a mobile app and has Claude Code work in a worktree, a separate working copy of her git repository. She worries that cleanup at the end of a task could delete edits she hasn't saved elsewhere.

Claude Code 2.1.327 changed the `ExitWorktree` tool to ask before removing a worktree that may hold unsaved work. In a session where she can answer, she gets the question first.

Where asking isn't possible, the removal is refused. That covers don't-ask mode and runs with nobody to answer. Three things can still allow the removal: an allow rule, auto mode, or bypass permissions mode. If Lucía relies on the safeguard, she should check whether any of those three applies to her sessions.